**I've been around open source long enough to be wary of process documents. What decision-making problems was SEP-2149 meant to fix in MCP?**

Community interviews and feedback surfaced several, and three of them concern decisions. SEP-2149, the Model Context Protocol group governance proposal created on 2025-01-15 and now Final, cited unclear authority first: it wasn't always clear what a working group could decide autonomously and what needed Core Maintainer approval (Core Maintainer is an org-wide contributor role), which caused hesitation and bottlenecks. It also cited inconsistent decision-making, where groups followed different norms and one meeting's decision could be contradicted in another with no process for resolving it. The third was missing escalation paths, which left stuck groups in prolonged disagreements or led to abandoned initiatives.